A sales operations lead has three chores before the quarterly review. He needs to see which large deals are about to close, load a spreadsheet export of new contacts, and clear out old activity records. He is unsure how to phrase such requests to a coding agent.

The Microsoft Dataverse plugin, which connects AI coding agents to Microsoft Dataverse, comes with example prompts in its Claude plugin marketplace listing. Three of them are data tasks that match his chores:

```
Show me my open deals over $100K closing this quarter
Import this CSV into the contacts table
Bulk delete activities older than 2024
```

The first is a query, the second is a data import, and the third is a bulk deletion. Each is a plain English sentence, which is how users describe goals to the agent once the plugin is connected.